Three notes about the same timezone bug, one of them wrong, plus a copy of the project's own directory listing: that is what a ski resort's developer finds in the lessons folder of the agent maintaining her lift-status app.

The folder is a memory system, a place where Claude Fable 5 records lessons from earlier runs and reads them later. The model does particularly well with one, and the recommended prompt includes three upkeep rules that address each problem she found:

```text
Don't save what the repo or chat history already records; update an existing note rather than creating a duplicate; delete notes that turn out to be wrong.
```

Under these rules the directory listing stays out because the repo already holds it. The timezone lesson lives in a single note that gets revised, and the mistaken version is removed. The same prompt asks for one lesson per file, topped by a one-line summary.